The IT lead of a music-streaming service keeps a YAML file in Git that describes how each Slack channel should be set up, and he wants Claude's behavior to follow that file too. His colleague at a sister company asks whether she should copy his approach, although her team runs everything through Terraform.

For him, the Claude Tag API fits. It changes Claude Tag settings, which control whether Claude is on in Slack and how it behaves. Keeping Slack configuration in a repository is one of four reasons to adjust them. The others are needing Claude on or off in one channel, wanting the same behavior across a workspace's channels, and having to approve each channel before Claude answers there.

Her team already uses Terraform, so it should manage Claude Tag with Terraform instead. The API is in beta and limited to Claude Enterprise organizations.